**No strong reason to pick any model in particular**

A developer at a nonprofit is building an assistant that drafts grant reports, reorganizes program notes and works through long scripting jobs on the donor database. Nothing about the project demands the lowest price or the fastest reply, and she has spent an afternoon comparing Claude model names without deciding.

Claude Opus 5.6 is the usual place to begin, because most workloads on Claude Platform start there. Its model ID is `claude-opus-5-6`. Anthropic built it for long-running agentic coding, meaning coding in which the model carries out many steps itself, and for knowledge work. Her mix of scripts and reports covers both.

The choice is a starting point for testing. She implements with `claude-opus-5-6`, runs her own prompts and data through it, and checks whether the results meet her requirements before considering another model.